`managedMcpServers`, the Claude Desktop key that lists an organization's managed MCP servers, gained a name-matching rule in v6.28899.2 (2026-11-19). A person's own MCP server, from `claude_desktop_config.json` or from an extension, stayed off if its name matched a server listed in this key or in an organization plugin. A similar name counts as a match, such as `Acme-Tools` and `acme_tools`, or `acme` and `acme (prod)`.